A memory tool path, such as `/memories/rules.md`, is the name that Claude gives to a note when it uses the memory tool in the Claude API. The memory tool lets Claude keep notes outside the conversation, with the developer's code doing the saving and reading. The path is only a label and does not refer to a real place. Your code chooses where each note actually goes, for example into a folder on your disk or into a database.